A computed control chart needs each measurement exactly as the gage wrote it, and a high-frequency sensor trace is not carried on any workbook tab. For those two reasons, the inspection export and the historian export bypass the consolidated dataset of Claude for Manufacturing during a root cause investigation and are read raw on purpose. The dataset keeps its authority over identity: it decides which lot and which work order a record belongs to. This division is laid down in the root-cause-capa skill.